A newsletter generator on the Claude API needs paragraphs, not Markdown. With current Claude models such as Claude 4.6 and later or Claude Haiku 4.5, skip the line "Do not use markdown in your response" and describe the target instead:

```text
Your response should be composed of smoothly flowing prose paragraphs.
```

The principle is to tell Claude what to do rather than what to avoid. Alternatively, ask for the prose sections to be written inside `<smoothly_flowing_prose_paragraphs>` tags, a technique called an XML format indicator.